To supply a secret such as an API token to a Claude Managed Agents run, list its container's ID in `vault_ids` at the moment the session or deployment is created. The container comes from `POST /v1/vaults`, whose body carries a `display_name`, and each credential is then posted to `/v1/vaults/$VAULT_ID/credentials`. Secrets can be written there but not read back. This optional object is the vault, and the launch-your-agent skill sets one up only when a credential is in hand.